For a Zoom webhook sample, the official repository is https://github.com/zoom/webhook-sample-node.js, and for a WebSocket sample it is https://github.com/zoom/websocket-js-sample. Zoom's Rivet library is at https://github.com/zoom/rivet-javascript. These three links appear under the heading "Official (by Zoom)" in `build-zoom-rest-api-app`, the Zoom REST API reference skill of the partner-built Zoom plugin in the anthropics/knowledge-work-plugins repository.